A first-year total investment of $909,000 for three senior engineers comes from adding $129,000 in one-time costs to $780,000 in annual recurring costs. The one-time figure is $43,000 per engineer: $30,000 for recruiting, $5,000 for onboarding and $8,000 for equipment and setup. On the recurring side, the line items listed are base salary, benefits and taxes at 30% of salary, and equity value. These made-up numbers for TechStart Inc illustrate the cost method of `hiring_decision.md`, the sample hiring report in Anthropic's claude-cookbooks repository.